A public health researcher preparing a systematic literature review had to report exactly how she found her papers, so that another team could repeat the search and a reader could see what she had run.

The OpenAlex connector for Claude handles a systematic search in four steps. First, Claude writes the query in OQL, which is OpenAlex's query language. Second, it previews the result count and a sample of what the query returns from the OpenAlex index of scholarly works. Third, it tightens the query. Finally, it hands the user the exact query to reproduce or cite. The preview shows the researcher the size and flavour of the results before the query is settled, and the final OQL text is something she can put in her methods and run again.